**Message and remedy for `credential_auth_required`**

Status `400` with the code `credential_auth_required` comes from the Claude Tag API (beta; available to Claude Enterprise organizations only) in response to an update of a Bundle credential. The message states the rule:

```text
auth: must include the secret in an update that lets the credential match more requests or changes another field of auth
```

To recover, send the same update again and put the secret in `auth`. The C# and Go SDKs name that field `Auth`.